Anthropic's `k12-lesson-differentiation` skill limits where its foundational literacy flag appears. The flag is a teacher-plan note warning that decoding or fluency intervention is the prerequisite need. For English language arts lessons in grades 6–12, the skill says to leave it out unless there is a specific signal of a late-identified reading disability. Its rationale is that below-level comprehension difficulty at those grades is more likely caused by vocabulary gaps, thin background knowledge, or weak inference skills.